**Q: Paused traces on a telemetry destination, then removed the setting from Terraform. Still no traces. Why?**

Removing the setting doesn't reset it. On `anthropic_telemetry_destination` in the Anthropic Terraform provider, the Boolean `traces.enabled` controls whether the destination receives traces. It defaults to true when the destination is created, and it cannot be null. If you take `enabled` out of the configuration later, the destination keeps whatever value it currently has, which in your case is false. Turn traces back on by setting the value yourself:

```terraform
resource "anthropic_telemetry_destination" "example_telemetry_destination" {
  endpoint_url = "https://gateway.example.com"
  workspaces   = { all = {} }
  traces       = { enabled = true }
}
```